A freelance developer asks for his halted security scan to resume, and Claude Code shows him an approval prompt for a git command. He wants to know what it is for.

In the Claude Security plugin for Claude Code, the continue-scan recipe checks that the repository is still at the scanned commit. The check happens when `scan-meta.json` in the run directory holds a `revision.commit`. Claude runs this from the stopped `Workflow` call's `scanRoot`, the root folder of the scan:

```
GIT_TERMINAL_PROMPT=0 git rev-parse HEAD
```

Run from there, git reads the same settings as the script that recorded the commit. When `pwd` does not print that folder, Claude adds `-C '<the call's scanRoot>'` to the command. Claude Code may ask for the user's approval at that point, and the recipe treats that prompt as expected.